The `session.error` event and the `cma-with-repositories` script are the two things to check when a repository is missing from a self-hosted Claude Managed Agents sandbox. A failed clone produces `session.error`, and the event names the cause for you to fix. The script does the cloning itself. If the session shows no error and you build your own sandbox image, confirm that the image runs the script before the worker, the process that runs tools such as `bash`.